Parallel tool use in the Claude API, where Claude calls several tools in one response, keeps working when the message history follows two formatting rules. First, every `tool_result` block (the outcome of one tool call) is returned in a single user message. Second, no text content appears before the tool results in that message. Any text belongs after the last `tool_result` block.